# Code review: interpreting absent fields on a Claude Code Review update activity

This Python function summarizes a `claude_code_review_repository_updated` activity, parsed into a dict from the Compliance API feed (`GET /v1/compliance/activities`):

```python
def summarize(a):
    return {
        "limit_usd": a.get("monthly_limit_usd_cents") or 0,
        "level": a.get("review_level") or "medium",
        "approvals_on": bool(a.get("approvals_enabled")),
    }
```

**Spend limit.** The unit is wrong, because `monthly_limit_usd_cents` and `previous_monthly_limit_usd_cents` are in US cents. Falling back to zero is also wrong. An absent limit means the repository has none of its own, and the organization's default, `repo_monthly_limit_usd_cents` on `claude_code_review_config_updated`, applies if one is set.

**Review level.** Values are `"low"` (Quick), `"medium"` (Standard) and `"high"` (Deep). The fallback skips a step: a repository without a level uses the organization-wide `review_level` from `claude_code_review_config_updated`, and gets Standard only if that is unset too.

**Claude Approvals.** `bool()` turns absence into off. The field is absent when no value is saved, in which case a repository follows its GitHub organization, or when approvals were off before and after the change. A `true` isn't the effective state either, since it doesn't override an off saved for the repository, its GitHub organization or the whole Claude organization. When `repo_name` is `"*"`, the value covers every repository of the GitHub organization.

Revised, with `org` as the latest `claude_code_review_config_updated` activity:

```python
def summarize(a, org):
    cents = a.get("monthly_limit_usd_cents")
    if cents is None:
        cents = org.get("repo_monthly_limit_usd_cents")
    return {
        "limit_usd": None if cents is None else cents / 100,
        "level": a.get("review_level") or org.get("review_level") or "medium",
        "approvals_reported": a.get("approvals_enabled"),
        "all_repos_of_github_org": a["repo_name"] == "*",
    }
```